Proving that an agent works in production involves running it in shadow mode, next to the people who currently do the job. Getting there takes a prototype, a set of evals, hillclimbing (improving the agent against those evals), and a production setup. All of these activities belong to the third of five phases in the methodology of Anthropic's forward deployed engineering team, the phase named "Build, evaluate, and prove it in production."